**Multiagent session, need all threads. Which flag?**

Use `--web`:

```sh
ant beta:sessions connect <session-id> --web
```

In a multiagent Managed Agents session, where a coordinator works with subagents, the browser viewer that this flag opens follows every thread. Plain `ant beta:sessions connect <session-id>` gives the terminal view, which tracks the primary thread and no other.

The terminal view is still useful for such sessions, since the primary thread includes the messages exchanged in both directions between the coordinator and its subagents. If those exchanges are what you want to read, stay in the terminal. To follow the other threads as well, switch to the browser viewer, which the `ant` CLI serves locally.